**Page size when listing RBAC Roles**

Twenty items per page is the default when a Claude Enterprise organization lists its RBAC Roles through the Claude API at `GET /v1/organizations/rbac_roles`. A caller that wants smaller or larger pages can ask for any size from 1 up to 1000 items. The optional query parameter that controls this is `limit`. Organizations outside Claude Enterprise do not have the RBAC Roles API.

```bash
curl "https://api.anthropic.com/v1/organizations/rbac_roles?limit=1000" \
    -H 'anthropic-version: 2026-10-21' \
    -H "Authorization: Bearer $ANTHROPIC_API_KEY"
```